A nonprofit's program coordinator has to produce slides for a donor meeting, a simple event website and a few posts to promote it, with no designer on staff. Gamma, one of the businesses in the Powered by Claude directory on claude.com, covers all three formats. It describes itself as an AI design partner for creating presentations, websites, social media and documents. On scale, Gamma's listing says that over 50 million users create 700,000 presentations and assets daily. The directory, a curated list of businesses that use Claude, tags Gamma under three categories: Communications, Business intelligence, and Data and analytics.